**A shipping tool with an address object inside an order object**

Deeply structured arguments can be easier to show than to explain. For a shipping tool defined through the Claude API, first write a clear `description`, since descriptions matter most. Then, because the input has nested objects, consider attaching a few concrete inputs that conform to the tool's `input_schema`. The same approach fits other complex inputs and parameters that are sensitive to format. The optional field that carries these schema-validated samples is `input_examples`.